**Owner and Primary Owner control over Gmail approvals**

Owners and Primary Owners on Claude's Team and Enterprise plans can limit the approval choices for the Gmail connector, which are **Permission mode**, **Tool permissions** and scheduled task approval modes. On these plans Claude can also still ask before it makes an email change, even when a tool is set to **Always allow** or the conversation is in the **Auto** permission mode.